The Claude Max plan supports longer, multi-step tasks. A subscriber can hand Claude work such as a report, a spreadsheet or a presentation, and Claude keeps going on it in the background. This is one of the key benefits of Max, the paid plan for individual consumers who collaborate with Claude frequently and need more usage than Pro offers.